**Q: I've been hunting through an existing workspace's settings in the Claude Console for the control over where data is stored at rest. What's the procedure for setting it?**

**A:** That setting is called workspace geo, and it also governs where endpoint processing such as code execution happens. You set it by creating a new workspace, because it can't be changed on one that already exists:

1. Open the Workspaces page at `platform.claude.com/settings/workspaces`.
2. Click **Create workspace**, which takes you to `platform.claude.com/settings/workspaces/new`.
3. Type a name for the workspace.
4. Confirm the value shown in the **Workspace geo** field. Only `"us"` is currently available.
5. Click **Create workspace** to finish.

Workspace geo is not configurable on Claude Platform on AWS or on Claude Models on Google Cloud (Anthropic managed).